Having finished a bug fix for the `anthropic` gem, the official Ruby SDK for the Claude API, a careful open-source volunteer asks herself whether she is expected to raise the version number and add a line to the list of changes.

That work is done by tooling. According to CLAUDE.md, the contributor guide of anthropics/anthropic-sdk-ruby, release automation writes these five things:

- `lib/anthropic/version.rb`
- `.release-please-manifest.json`
- the gem's own entry in `Gemfile.lock`
- the version block in `README.md`
- `CHANGELOG.md`

Two items on the list are parts of files. In `Gemfile.lock` the automation writes the entry for the gem itself, and in `README.md` it writes the version block, where the Gemfile line for installing the gem appears. The volunteer can leave all five to the release flow and keep her pull request to the fix.